**Briefing for a team lead: status reporting and billing in Linear**

*Subject.* Linear, a product development system listed in the Claude Marketplace as "Powered by Claude." This briefing covers two capabilities that bear on coordination, followed by the terms for paying for Claude usage.

*Keeping teammates informed.* Linear's listing says the product can summarize progress, surface blockers, and draft project updates. The stated purpose is that teammates can see what needs attention.

*Cutting routine coordination.* The listing also says that recurring workflows can be automated. It gives two examples to mark the range: reviewing incoming issues and preparing weekly updates. Updates thus appear twice in the listing, once as project updates that can be drafted and once as weekly updates whose preparation can be automated.

*Paying for Claude usage.* Linear supports linked billing, which is in beta. The arrangement is open to a Claude Platform organization that Anthropic bills directly. Such an organization can be linked in Linear, and the Claude usage there is then billed by Anthropic.

*Payment options and limits under linked billing (beta).*
- Claude usage in Linear can be paid through an existing Anthropic commitment or on a pay-as-you-go basis.
- Some credits can't be used.
- A subscription charged by Linear, if there is one, is billed separately from the Claude usage.

*Points to settle before linking.* Confirm that Anthropic bills your Claude Platform organization directly, since linking depends on it. Decide between an existing commitment and pay as you go, and keep any Linear subscription as its own line in the budget.